**Q: What does Claude Code mean by "Claude can't see checks or comments on" my host? I have repos on a self-hosted GitLab server and on Gitea.**

Claude Code couldn't use the code host's web API when the watch started. The watch is the follow-up work on your pull request that `/ship` or `/steward` begins.

Type `/ship terms` first. If it gives a cause, fix that cause and type `/steward` again with any arguments that you used before. On a self-hosted GitLab or Bitbucket server, the message can mean that Claude Code can't use the server's web API yet, and you need to set up the server from a terminal.

Gitea is a host of another kind, outside GitHub, GitLab, Bitbucket, and Azure DevOps. There, you have to watch checks and comments yourself.